The social-content-engine skill in Anthropic's small-business plugin paces Canva generation at Step 6 to stay under Canva's rate limit. Claude works through the calendar one row at a time: the row's 3 candidate designs fire in parallel, a 30-second pause follows, and then the next row begins. The skill's gotchas file puts this pace at about 12 designs per minute and describes it as well under the quota.